`claude plugin test` changed in two ways in Claude Code 2.1.299 (October 14, 2026). In `ui.render` trees, each mod's Box or Text root began carrying a marker that names the mod:

```
part: { plugin }
```

Exact-tree assertions must include it. The command also began failing a call to a mod's served `$` method that has not answered within ten seconds, which matches what a session does.